`duplicateAnAsset` and `Deleteassetitems` are two operations in the Asset Library tag of the Zoom Contact Center API. The first is a POST that duplicates an asset, and the second is a DELETE that removes an asset's items. Both take the asset's ID in the path, as the Zoom plugin's Contact Center inventory shows:

```
POST   /contact_center/asset_library/assets/{assetId}/duplicate  duplicateAnAsset
DELETE /contact_center/asset_library/assets/{assetId}/items      Deleteassetitems
```